Ten human-readable questions make up an evaluation of an MCP server. Every one should have a single verifiable value as its answer, worked out by the author beforehand, and should be realistic, unambiguous, clear and concise, yet complex enough to take potentially dozens of steps or tool calls. The only operations needed to reach the answers must be read-only, independent, non-destructive and idempotent (safe to repeat without changing the result). These requirements are set by the MCP Server Evaluation Guide, a file in the mcp-builder skill of Anthropic's anthropics/skills repository.